Incoming messages at a bike-share company are sorted into "billing," "broken bike" or "other," riders expect an instant reply, and the support lead has a tight monthly token allowance. A colleague suggests having one AI draft each answer and another critique it over several rounds. Anthropic's "Building Effective AI Agents" guide calls this the evaluator-optimizer pattern and says not to use it in three settings: real-time applications requiring immediate responses, simple routine tasks like basic classification, and resource-constrained environments with strict token budgets. The guide notes that the pattern repeats in cycles until quality standards are met and comes with higher token costs. The bike-share setup matches all three warnings: replies must be immediate, the sorting is basic classification, and the budget is strict.